**`plugin_ids` on a Claude Tag Bundle**

The `plugin_ids` field holds a Bundle's plugins in the Claude Tag API, which is in beta and offered only to Claude Enterprise organizations. Some SDKs spell it differently:

| SDK | Field |
| --- | --- |
| Java | `pluginIds` |
| C# | `PluginIds` |
| PHP | `pluginIDs` |
| Go | `PluginIDs` |

To look up the IDs themselves, use the Plugins API, which returns your organization's plugin IDs as a paginated list. Organizations with HIPAA readiness enabled can't use the Plugins API.